**Hook matchers match tool names only (Claude Agent SDK)**

A matcher on a tool event in the Claude Agent SDK, such as `"Write|Edit"` on `PreToolUse`, is tested only against the tool name. File paths and other tool arguments play no part in the match. Filtering by path happens inside the callback, which reads `tool_input.file_path` and returns an empty object for files it should ignore. This TypeScript hook skips anything that is not a markdown file:

```typescript
const myHook: HookCallback = async (input, toolUseID, { signal }) => {
  const preInput = input as PreToolUseHookInput;
  const toolInput = preInput.tool_input as Record<string, unknown>;
  const filePath = toolInput?.file_path as string;
  if (!filePath?.endsWith(".md")) return {}; // Skip non-markdown files
  // Process markdown files...
  return {};
};
```